**Is there a way to pull information about our Epiq legal matters into Claude?**

Yes. Epiq AI is a plugin listed in the Claude marketplace at claude.com/marketplace/plugins/epiq-ai. Its listing says the plugin speeds up fact research in legal and compliance matters, and that it does this by bringing Epiq AI™ project and matter information directly into Claude. The one-line description on the marketplace page reads "Accelerate fact research in legal and compliance matters in Epiq AI", and the page carries an "Add to Claude" link for adding the plugin.